Before shipping a podcast-planning assistant on `claude-sonnet-5-6`, a solo developer wants to know whether shortening long chats can harm Claude's earlier reasoning.

On the Claude API, compaction (beta, header `compact-2026-09-04`) replaces older messages with a block holding a summary. It interacts with preserved thinking, where the model checks earlier thinking against its original conversation, only when both of these are true:

1. The app sends thinking blocks back to a model with preserved thinking.
2. The app keeps turns after the compaction block, or after its own summary or cut.

Kept turns are whatever follows the block. They arise in two ways: recent turns left out of the compaction request, or turns that arrived while the API was writing the summary in the background. The podcast app returns thinking blocks and lets users keep typing during summarization, so it has kept turns and the validity conditions apply.